**Choosing the HTTP status for an MCP protocol error**

Three situations on the Streamable HTTP transport of the Model Context Protocol (MCP) were given mandatory HTTP statuses by SEP-2575 in the specification revision of 2026-07-28. A request missing a required `_meta` field, and a request depending on a client capability the client never declared, both MUST be answered with `400 Bad Request`. A call to a method that the server has not implemented MUST be answered with `404 Not Found`.